Which tenders close soon, and which opportunities sit in a given folder or carry a given tag? Questions of that sort call for finding, reviewing and assessing Mercado Público tenders inside Masnet. In the Masnet plugin, listed in the Claude marketplace for Chilean public procurement, that job goes to the skill named masnet-licitaciones.